`anthropic[google_cloud]`, `anthropic[vertex]`, `anthropic[aws]` and `anthropic[bedrock]` are the pip extras that the Anthropic Python SDK's cloud platform clients depend on. The `google_cloud` extra serves `AnthropicGoogleCloud`, a beta client for Claude Models on Google Cloud (Anthropic managed). The `vertex` extra serves `AnthropicVertex`, for Claude Models on Google Cloud (Google managed). The `aws` extra serves `AnthropicAWS`, a beta client for Claude Platform on AWS. The `bedrock` extra covers both Amazon Bedrock clients, `AnthropicBedrockMantle` and `AnthropicBedrock`. Microsoft Foundry's client, `AnthropicFoundry`, has no extra.

```bash
pip install "anthropic[google_cloud]"
pip install "anthropic[vertex]"
pip install "anthropic[aws]"
pip install "anthropic[bedrock]"
```